The `Status:` banner sits near the top of `lessons.md`, the incident log in Anthropic's On-Call Kit. It is a single line that is kept current, and the log's entries follow below it, newest first. The template describes the banner as the resume point: anyone, or any session, picking up the file reads the first five lines and knows where things stand. The template has Claude update the banner whenever it appends an entry. Its sample text reads:

```
Status: {{one line, kept current — e.g. "quiet week; watching the
runner-image pin from INC-example; next: promote #merge-queue (3
recurrences)"}}
```